`results()` does not exist on `$client->messages->batches` in the Claude API PHP SDK. A Message Batch, which groups message requests into one submission, has a single results method in PHP, and it is `resultsStream()`. Any code written against `results()` has to be changed to call `resultsStream()` with the batch ID and loop over the entries.

```php
// There is no $client->messages->batches->results()
foreach ($client->messages->batches->resultsStream($batch->id) as $entry) {
    echo $entry->customID, "\n";
}
```